**Review questions on Claude Desktop v20.12914.0**

Each question concerns a managed configuration change that Claude Desktop v20.12914.0 (2026-12-31) introduced.

**1. A user reached `inferenceMaxTokensPerWindow`, yet the organization's collector received nothing. What should be checked?**
The release sent `custom3p_token_limit_reached` only if `otlpEndpoint` is set and `otlpDesktopLogLevel` isn't `off`. Either setting can explain the silence.

**2. The `relaunchEnforcementHours` time is up and a command is running in a Terminal tab. Did the app restart at once?**
Not unless the value is `0`. The restart waited up to 6 hours for uploads, imports and Terminal tab commands, then up to 6 more while a Mac's keychain is locked, with sleep not counted.

**3. An SSH host is in `sshHostAllowlist`, the organization uses Claude Models on Google Cloud, and the host received no token. Why?**
For Code sessions, the app gave such hosts a short-lived token from the user's Google sign-in, good only for Claude. It sends none when `inferenceVertexOAuthScopes` allows more.

**4. With `skillScanningEnabled` set to `true`, a memory wasn't saved in the Claude tab. Is that expected?**
It is expected if the security check of the memory's text couldn't be completed, because the release stopped Claude from saving in that case.

**5. Under the same setting, what runs while an updated skill is scanned?**
The skill's previous version stays in use.

**6. Did users get to review project instructions copied from the computer's earlier third-party sessions?**
With `automatic3pImport` on in `claudeAiImport`, they did not. The instructions were used at once.